**Someone unpublished an artifact. Which field in the compliance log tells me which one?**

Look at `claude_published_artifact_id`. In the Compliance API activity feed (`GET /v1/compliance/activities`), deleting or unpublishing a published artifact produces an activity of type `claude_published_artifact_deleted`, and that string field holds the published artifact's identifier. The activity is recorded whether the artifact was removed by its creator, by an organization admin, through the Compliance API, or by Anthropic (for example, for a policy violation). One artifact can have more than one of these activities, such as when its deletion is retried, so if you are counting removed artifacts, count distinct values of `claude_published_artifact_id` instead of counting activities.